**Q: Odd one. In Claude Code with sandbox auto-allow, `npm test` runs with no prompt, but the same command with an env var in front triggered one. Why?**

The variable assignment is the likely cause. Auto-allow in Claude Code's Bash sandboxing approves most sandboxed Bash commands without asking, but commands that set a variable first are an exception. For example:

```bash
FOO=bar npm test
```

Because this line sets `FOO` before running `npm test`, Claude Code can still ask you about it or block it, even though the command is sandboxed and auto-allow is on. The exception concerns the form of the command, with an assignment ahead of the program name, and is not specific to npm.